After a conference wraps up, an event-planning agent still has a folder of vendor notes and seating drafts that nobody needs. The developer wants Claude to be able to clear it out in one step.

The memory tool on the Claude API, which keeps files under `/memories` across conversations, includes a `delete` command. It takes a single `path` that can name either a file or a directory:

```json
{
  "command": "delete",
  "path": "/memories/spring_conference"
}
```

Because the tool is client-side, the application's handler performs the removal. For a directory, deletion is recursive: the directory goes, along with all the files and subdirectories inside it. The recommended success string is `"Successfully deleted {path}"`, which here reads `Successfully deleted /memories/spring_conference`. The `/memories` root itself is the exception, and the handler should reject a request to delete it.